Before each client call, Omar, an account executive, copies email threads, calendar notes and CRM records into a chat so Claude has the background. Some tasks need all of it, and others need only his email.

Connectors in Claude Cowork replace the copying. A connector is how Claude reaches into an app where work already happens: email, calendar, a team messaging tool, a CRM or cloud storage.

Omar sets up each connector once. After that, he opens the + menu in the message box and toggles connectors on or off according to the task at hand. For call preparation he switches on email, calendar and the CRM. For a task that draws only on old messages from a client, he leaves email on and turns the others off, with no need to repeat the setup later.